**Q: My plan is to start a Claude Managed Agents session from Java and then have the agent clone our repository itself. Is there a more direct route?**

Yes. A GitHub repository can be mounted into the session as a session resource, meaning something you attach to the session. With the Anthropic Java SDK you pass that resource at creation time, in the params given to `client.beta().sessions().create(...)`, which lives in the beta namespace. The agent and the environment must already exist, because the session refers to them by ID. On `SessionCreateParams.builder()`, the mount is added like this:

```java
.addResource(BetaManagedAgentsGitHubRepositoryResourceParams.builder()
    .url("https://github.com/org/repo")
    .mountPath("/workspace/repo")
    .authorizationToken("ghp_your_github_token")
    .build())
```

The repository is then mounted at the path you chose, here `/workspace/repo`.